Rule R8, "Scope and defaults," in the science reference of Anthropic's `k12-lesson-differentiation` skill, tells Claude what to do about tier scope. If the teacher has not specified it, Claude is to ask one combined question before generating: whether below / at / above grade-level tiers are the right three, and whether there are specific learner needs such as ELL (English language learner) levels or IEP (individualized education program) goal areas. If scope is already specified, the instruction is to apply defaults silently and proceed.